Automating a weekly scan in Claude Managed Agents (beta) from Python takes a single request once `agent` and `environment` objects exist. The request says when to run (Fridays at 20:00 New York time), what message opens each session, and which agent and environment do the work.

```python
deployment = client.beta.deployments.create(
    name="Weekly compliance scan",
    schedule={"type": "cron", "expression": "0 20 * * 5", "timezone": "America/New_York"},
    initial_events=[
        {
            "type": "user.message",
            "content": [{"type": "text", "text": "Run the weekly compliance scan."}],
        },
    ],
    agent=agent.id,
    environment_id=environment.id,
)
```

What this produces is a scheduled deployment, and the method responsible is `client.beta.deployments.create`.